Because an engineer reading a security report tends to stop partway down, the most important findings need to come first. To achieve that, findings are sorted on two keys: severity, meaning exploitability and impact, and then confidence, which breaks ties among findings of equal severity. This ordering rule for CLAUDE-SECURITY-RESULTS.md is set by the report spec of the Claude Security plugin for Claude Code.